Actual available hours per person, after paid time off (PTO), holidays and recurring meetings, are what Claude is instructed to calculate if a calendar is connected. A connected project tracker adds automatic retrieval of ticket assignments and current workload, along with each person's upcoming sprint or quarter commitments. These conditional instructions come from the `/capacity-plan` skill of the Operations plugin in Anthropic's knowledge-work-plugins repository.